**Choosing a provider by credential format**

The credential that an automated MCP (Model Context Protocol) client holds determines which SDK class it uses. Signed JWT assertions are the recommended format, because they are short-lived and do not require transmitting the signing key; for these, use `PrivateKeyJwtProvider` in the TypeScript SDK or `PrivateKeyJWTOAuthProvider` in the Python SDK. Simpler deployments can use a client secret, a long-lived credential that should be kept in a secrets manager and rotated; the matching classes are `ClientCredentialsProvider` in TypeScript and `ClientCredentialsOAuthProvider` in Python.